An administrator who has read the files of a blocked skill or plugin and wants to permit it can do so in Claude Desktop on third-party (3P) 20.24353.0 or later. Blocks come from skill scanning, the app's check for malicious content. The item's page must show **Copy fingerprint for your admin**, and anything blocked by an older app version has to be uploaded again first. The user clicks the button, and the administrator then adds the resulting fingerprint to `skillScanningAllowedFingerprints`.